**Q: Does `expiresAt` take the same kind of value on update as on create for a Managed Agents MCP credential, or do I need two conversions in my Java helper?**

One conversion covers both. Whether you're creating or updating an MCP OAuth credential in a Claude Managed Agents vault, the Anthropic Java SDK takes the token's expiry as a `java.time.OffsetDateTime`, which you can parse from a timestamp string.

```java
import java.time.OffsetDateTime;

var expiry = OffsetDateTime.parse("2026-05-15T00:00:00Z");
```

Give `expiry` to `.expiresAt(...)` on `BetaManagedAgentsMcpOAuthCreateParams.builder()` when first storing the token, or on `BetaManagedAgentsMcpOAuthUpdateParams.builder()` when rotating it. Those builders produce the `auth` value for the beta calls `client.beta().vaults().credentials().create(...)` and `client.beta().vaults().credentials().update(...)` respectively.